**A template vanished from our org's shared gallery in Claude Design. How do I find out whether somebody pulled it?**

Search the Compliance API activity feed for `design_project_unpublished`. That activity is written when a Claude Design template or design system is unpublished, which takes it out of its organization's shared gallery. The `design_project_id` field, with a value like "design_proj_01HX...", tells you which project it was, and `actor` shows who performed the action.

```
GET /v1/compliance/activities?activity_types[]=design_project_unpublished
```

Deletion is logged under a different type, `design_project_deleted`, so check that one too if you find no unpublish event for the template.